**Reading `source` in a mixed entry**

*Help me read this, from a Claude workspace listing with `include_inherited=true`. Same group, two different sources?*

```json
[
  { "type": "requests_per_minute", "value": 1000, "org_limit": 4000, "source": { "type": "workspace" } },
  { "type": "output_tokens_per_minute", "value": 800000, "org_limit": 800000, "source": { "type": "organization" } }
]
```

A single Rate Limits API entry can combine overridden and inherited limits, and `source.type` labels each one. The first line is an override stored on the workspace: 1,000 requests per minute against an organization value of 4,000. The second is inherited, since the workspace stores nothing for output tokens per minute. Whenever the source is `organization`, `value` equals `org_limit`, here 800,000. In the Python SDK, the label is `limit.source.type`. The endpoint belongs to the Admin API.